An escape-room designer is testing a hint-giving agent that calls functions to check puzzle progress. She wants to run the same script against several recent Claude models and needs a list of IDs that her automatic tool loop will work with.

Her script uses the SDK tool runner, Anthropic's beta helper that executes tools when Claude calls them. Its supported models include:

- **Fable:** `claude-fable-5`, `claude-fable-5-1`, `claude-fable-5-2`
- **Mythos:** `claude-mythos-5`, `claude-mythos-5-1`, `claude-mythos-5-2`, `claude-mythos-preview`
- **Opus:** `claude-opus-5`, `claude-opus-5-5`, `claude-opus-5-6`
- **Sonnet:** `claude-sonnet-5`, `claude-sonnet-5-5`, `claude-sonnet-5-6`
- **Haiku:** `claude-haiku-5-5`

Several Claude 4-generation models are supported too, among them `claude-opus-4-8` and `claude-sonnet-4-6`. For each test run, she puts one of these IDs in the runner's `model` parameter.